Closing a slow tool call on the Claude Messages API takes no special marker: any `tool_result` block that doesn't say `status: "running"` ends it. Keeping the call open is the case that needs the marker, so an application whose build is still going includes `status: "running"` in its answer. The async tools feature, available on select models including Claude Opus 4.8, calls the closing kind a final result and the kind that leaves the call open a running result.